A controller at a kitchenware brand dreads month end. The warehouse team's view of what sold and shipped never quite matches the ledger, because sales arrive through several channels and each is tracked somewhere different. He asks whether one product can hold both views.

Fulfil, the ERP for growing e-commerce brands, describes itself that way in its Claude marketplace listing. According to Fulfil, one system runs orders from Shopify, marketplaces, wholesale and retail, together with inventory across warehouses, fulfillment, EDI, purchasing and accounting. The consequence Fulfil draws is that "the operational record and the financial record are the same record." By that account, what operations sees and what accounting sees come from a single record. The Fulfil connector lets Claude work from those records, so the controller could put both operational and accounting questions to Claude.